Connecting the clinic to the pantry took an integration with four jobs at Mid-Ohio Food Collective: bringing a provider's referral into the FreshTrak pantry system, enrolling the patient, logging each visit to the Mid-Ohio Farmacy program, and reporting the outcome to the care team. The food bank's team built it with Claude, according to Anthropic's case study. Referrals begin when providers at partner health systems screen patients for food insecurity, and they are linked to the electronic health record. The platform that handles all of this is FreshTrak Health.